**Preventing bad tool calls with schema constraints**

Each constraint written into an MCP tool's parameter schema removes one way for a call to fail at runtime. An ID can be held to a regex pattern rather than left as a bare `z.string()`, a limit can be a bounded integer with a default, and a choice can be an enumeration of its allowed values:

```typescript
z.string().regex(/^usr_[a-z0-9]{12}$/)
z.number().int().min(1).max(100).default(20)
z.enum(["open", "closed", "all"])
```

These three examples illustrate "Tight schemas prevent bad calls", the rule in the tool-design reference of the `mcp-server-dev` plugin's `build-mcp-server` skill.